# Code review: starting a Claude Managed Agents session in a cloud environment (Python)

A pull request adds the following Python SDK code, where `client` is an existing SDK client and `agent` is an agent created earlier. It defines an environment, the sandbox configuration where the agent runs, and then starts a session in it.

```python
environment = client.beta.environments.create(
    name="python-dev",
    config={
        "type": "cloud",
        "networking": {"type": "limited", "allow_package_managers": True},
    },
)

session = client.beta.sessions.create(
    agent=agent.id,
    environment_id=environment.id,
)
```

The pull request description reads: "Uses the stable sandbox API. Nothing to clean up afterward." The calls are fine, but the reviewer asks for changes to the description.

**Comment 1: this isn't a stable API.** Cloud sandboxes, meaning `type: cloud` environments, are a beta feature regardless of which model the agent uses. No model choice makes them generally available, so the word "stable" should go.

**Comment 2: name the header.** Cloud environments in Managed Agents require the beta header `managed-agents-2026-04-01`. A beta header is how Claude Platform grants access to experimental features and new model capabilities ahead of their arrival in the standard API. Recording the exact value tells future maintainers which beta the code depends on.

**Comment 3: there is something to clean up.** The second call creates a session, and sessions hold state. The session's transcript remains until someone deletes it. The description should say who deletes transcripts and when. The environment also lasts until it is archived or deleted.

The author's revised description: "Uses Managed Agents cloud sandboxes (beta, `managed-agents-2026-04-01`). Session transcripts persist until deleted."